A data engineer is planning a new pipeline and does not know where the relevant material lives. Some of it may be in database tables, some in files, and the business definitions and rules are recorded separately. He wants one place to search for all of it.

The Informatica plugin for Claude, listed in the Claude marketplace, searches the enterprise catalog of Informatica Intelligent Data Management Cloud (IDMC). It finds five kinds of items there: tables, columns, files, glossary terms and policies. The search therefore covers the data assets as well as the definitions and rules recorded in the catalog.

He asks in everyday language, as in the listing's example "Find certified tables with customer revenue data and tell me who owns them". Using the plugin requires an Informatica IDMC tenant and the Informatica Catalog Discovery connector.